# The `anthropic_models` data source in the Anthropic Terraform provider

The Anthropic Terraform provider manages an Anthropic organization and its Claude Managed Agents resources as code. It is public beta software, and `anthropics/anthropic` is its only official source address. Its `anthropic_models` data source lists Claude models: it accepts two optional arguments, `max_items` and `model_lifecycle`, and returns the models in a read-only list called `items`.

Every entry in `items` describes one model through ten read-only attributes. Three of them identify it. `id` is the unique model identifier, `display_name` is a name meant for people to read, and `line` is the model line it belongs to. Claude Opus 4.5 and Claude Opus 4.6, for instance, both carry the line `opus`. The available values are "haiku", "sonnet", "opus", "fable" and "mythos", and more may be added. A model outside any line has `line` set to `null`, and the provider's documentation says not to infer a line from the `id`.

Four attributes place the model in its life cycle: `created_at`, `deprecated_at`, `retires_at` and `model_lifecycle`.

Two numbers give size limits. `max_input_tokens` is the largest input context window the model offers, counted in tokens. `max_tokens` is the highest value that the `max_tokens` request parameter can take with that model.

The tenth attribute, `capabilities`, is an object that maps capability names to their support details. Its keys are always present for all known capabilities, which are `async_tools`, `batch`, `citations`, `code_execution`, `context_management`, `effort`, `image_input`, `pdf_input`, `server_tools`, `structured_outputs` and `thinking`.